**Stable and beta as parallel copies**

Stable and beta are parallel copies, according to the rules the Claude SDKs share as recorded in the CLAUDE.md of anthropic-sdk-typescript. This holds for the generated types and for the hand-written helpers over them, so whoever changes one should check whether its stable or beta twin needs the same change. The ways to create a message are copies too: behavior added to `create` usually belongs on the streaming, parsing, and tool-runner entry points.